**External versus internal causes of card declines: a comparison from oncall-kit**

In Anthropic's anthropics/oncall-kit repository, the fictional card-declines triage reference for a made-up web shop contains a correlation table of four rows under the columns "If you see / And / It usually means / Then". The table sits between the ordered first checks and the known causes, and each row cites a count and incident IDs, all of them sample data. Two rows describe causes outside the shop and two describe causes inside it.

| Origin | Signal | Second condition | Usual meaning | Action | Seen |
|---|---|---|---|---|---|
| External | One processor's declines spiked | Its status feed shows degradation | Upstream outage | Propose failover per runbook | 5× |
| External | Declines up for one card network only | Issuer-decline codes dominate | Issuer-side event | Comms to support, no code action | 3× |
| Internal | The shop's risk rejections spiked | A risk-rule change in the window | Rule over-matching | Propose rule rollback | 4× |
| Internal | Gateway 5xx mixed with declines | A checkout deploy in the window | Regression presenting as declines | Treat as deploy-rollout class instead | 2× |

Each row pairs a signal with a second condition, and even the pair yields only what the pattern "usually means". The external rows differ in whether the shop changes anything: failover is proposed for an upstream outage, while an issuer-side event calls only for communication. The internal rows differ in whether the incident stays in this class, since the regression row hands it to deploy-rollout.

Telling the rows apart depends on an earlier check, which samples 20 decline reasons from logs. That sample separates issuer declines, gateway errors and the shop's own risk rejections, which the reference treats as three different incidents.